**Our other tools are all prefixed, like `crm_lookup`. Can I register Claude's memory tool as `crm_memory` and describe its parameters the way I do for those?**

No on both counts. The memory tool, which lets Claude keep files across conversations, is provided by Anthropic, so it is declared differently from the tools you design yourself. Its `name` has to be exactly `memory`, and you leave out the input schema. Two fields make up the whole declaration in the Claude API request's `tools` array:

```json
{"type": "memory_20250818", "name": "memory"}
```

Nothing else is configured in that entry. Where the files live is decided by the client-side handler in your application, which runs the operations Claude requests and must reject paths outside `/memories`.